An engineer inherits a script that writes product blurbs for an online furniture shop. Its config names `claude-1.3`, and the Messages API on the Claude API answers with a 404 `not_found_error`. He wonders whether stepping back to `claude-1.2` or `claude-1.0` would get the script running again.

None of those IDs will work. All four Claude 1 model IDs, `claude-1.0`, `claude-1.1`, `claude-1.2` and `claude-1.3`, share one retirement date: November 6, 2024. In Anthropic's model lifecycle, "retired" means that the model is no longer available and requests to it fail, unlike a "deprecated" model, which still functions.

The script needs a model from outside the Claude 1 family. Anthropic lists `claude-haiku-4-5-20251001` as the recommended replacement for each of the four IDs, so he puts that string in the config in place of `claude-1.3`.